A backend developer at a logistics firm wants to fix one line of explanatory text on a Claude API environment. His helper script collects every setting it can find and packs them all into the request, because he assumes a small request will be rejected.

The Claude API's beta Update Environment method, `POST /v1/environments/{environment_id}`, has no required body fields. It accepts five parameters, and each is optional: `config` for the configuration, `description`, `metadata` for key-value pairs, `name`, and `scope` for visibility. A body with a single field is a valid update, so his whole request body can be:

```json
{"description": "Python environment with data-analysis packages."}
```

He sends it with the headers `Content-Type: application/json`, `anthropic-version: 2026-10-21` and `anthropic-beta: managed-agents-2026-04-01`, plus his credentials.